An engineer at a game studio maintains a tool that configures Claude for the studio's Slack channels. Her error handler matches on fragments of message text, because the same HTTP status keeps appearing for unrelated problems.

The Claude Tag API, a beta for Claude Enterprise organizations only, offers a more direct signal. Its errors use the standard Claude API error shape, and when a status has more than one possible cause, the response can include a code at `error.details.error_code`. Her handler should read that field first and branch on its value. The field isn't always there, so the handler needs a fallback that decides by the HTTP status alone.

Before debugging further, she should check her tooling. Anyone calling the Claude Tag API through a client SDK or the `ant` CLI should install the latest version first.